**Troubleshooting: the Claude Code skill list doesn't match my changes**

*Symptom: a skill I just created isn't available.*
Claude Code watches `~/.claude/skills/`, the project's `.claude/skills/`, and any `.claude/skills/` inside a directory passed with `--add-dir`. Additions, edits, and removals there take effect in the running session. Bare mode is the exception, since it has no watching. When a new skill fails to show up, run `/reload-skills`.

*Symptom: the skill never loads, and a notice appears at startup.*
Check the name. `anthropic-skills` and every name beginning with `anthropic-skills:` belong to skills synced from your claude.ai account. Outside a plugin, a skill, custom command, or saved workflow with such a name doesn't load. The startup notice identifies the first item you need to rename or edit.

*Symptom: my `SKILL.md` edits apply, but other files in the folder seem stale.*
Live detection covers `SKILL.md` text. When the skill folder is also a plugin, run `/reload-plugins` after changing `.mcp.json`, `agents/`, `output-styles/`, or `hooks/`. One case under `hooks/` doesn't need the command: a mod's module file when it reloads on its own.

*Symptom: a skill I deleted came back.*
Look for it under `claude.ai sync` in `/skills`. That label marks a skill downloaded from your claude.ai account, and the next sync restores manually deleted files while the skill is still enabled there. Switch it off for your claude.ai account instead, restart Claude Code in the terminal, and open `/skills` to confirm. If the row remains, give it 10 minutes and restart again.